**Do I have to pick one kind of MCP server?**

*I assumed that once I start writing in-process tools with the Claude Agent SDK for Python, I have to give up my external servers. Is it all or nothing?*

No, the two kinds work side by side. The Claude Agent SDK for Python accepts in-process SDK MCP servers (built with `create_sdk_mcp_server` and running inside your application) and external MCP servers (running as subprocesses) in the same `mcp_servers` dict. An in-process entry's value is the server object, while an external entry's value is a stdio dict. Here `sdk_server` is an in-process server you created earlier:

```python
options = ClaudeAgentOptions(
    mcp_servers={
        "internal": sdk_server,
        "external": {
            "type": "stdio",
            "command": "external-server"
        }
    }
)
```